**`/claude-api` skill update**

`/claude-api` is a skill in Claude Code, Anthropic's agentic coding tool for the terminal. According to the Claude Code changelog, it was updated to cover Managed Agents alongside the Claude API. The update is recorded twice, once in the entry for version 2.1.97 and again in the entry for version 2.1.98.